A music-licensing startup keeps its own database table of submitted agent jobs to estimate the backlog, and the numbers drift whenever a machine restarts. The developer would prefer to ask the queue directly and needs the response shape to write a parser.

Claude Managed Agents offers a `stats` call for the work queue of a self-hosted environment, the setup where the startup's own workers poll for work and execute tools. It is `client.beta.environments.work.stats(environment_id)` in the SDK and `GET /v1/environments/{id}/work/stats` over REST. The result looks like this:

```
{type:"work_queue_stats", depth, pending, oldest_queued_at, workers_polling}
```

So `type` is `"work_queue_stats"`, alongside four fields: `depth`, `pending`, `oldest_queued_at` and `workers_polling`. The call takes `x-api-key` and the `managed-agents-2026-04-01` beta header, and should be made from outside the worker host so that agent tool calls can't reach the key.